What would a catalog of 1,000 product photos cost to send to Claude? On Claude Opus 5.6, at $4 USD per million input tokens, the answer is near $19.14 USD for 3840x2160 px files and near $5.18 USD for 1000x1000 px files. The smaller files run near $1.30 USD on Claude Haiku 4.5, where a million input tokens cost $1 USD. Each figure comes from one calculation: the images' visual tokens, meaning 28×28-pixel patches, multiplied by the model's input-token price.